**Bug report: our proxy check script rejects healthy MCP tunnel pods**

*An invented report against a team's internal script for a Claude Enterprise MCP tunnel on Helm, routed through an HTTP forward proxy.*

**Script line under suspicion**

```bash
kubectl -n mcp-tunnel exec "$POD" -c tunnel-client -- \
  /tunnel-client doctor --config /etc/tunnel-client/config/tunnel-client-config.yaml |
  grep -E "SKIP|FAIL" && echo "broken"
```

The tunnel client's `doctor` command shows how the client connects to Anthropic. The script prints "broken" for every pod.

**Cause.** `path` lines start with `SKIP` in normal output, because the `auth` check is the one that tests the connection. Matching on `SKIP` flags correct results.

**Why dropping `SKIP` from the pattern isn't enough.** The absence of `FAIL` doesn't define a pass. Each of the two `relay.anthropic.com` hostnames needs a `path` line that names the forward proxy plus an `auth` line beginning with `OK`. Anything less means stopping, fixing the cause and running the command again.

**Other defects found**

- *No retry.* A lone `FAIL` on an `auth` line can come from a deployment at Anthropic, so the first response is a rerun. Only a second `FAIL` leads to checking the proxy's address and settings and finding the message in the tunnel client errors.
- *Runs too early.* The check begins after the rollout ends and this list contains no old pod:

```bash
kubectl -n mcp-tunnel get pods -l app.kubernetes.io/component=gateway
```

- *Samples one pod.* The command has to run on each pod in that list.
- *Hardcoded name.* An install with another name needs that name wherever `mcp-tunnel` appears.